**How do I tell which part of our Claude API speed-up was free and which part we'd be paying for?**

Read the two results of the measured latency search side by side. That search weighs many changes on your eval, then picks the fastest eligible configuration (model, effort and thinking settings with their combination of changes) twice.

The first pick comes from configurations that cost no more per task than the baseline, your current setup. Its improvement is what the changes give with no money added. The second pick comes from every eligible configuration, meaning all that clear the quality bar, hold any limit on the second wait (a latency measure tracked beside the chosen one) and fit the cost limit. The gap between the two picks is what the extra dollars buy.